Finding out why a retried Claude request missed its discount takes a log entry, because a best-effort retry still succeeds when its credit token fails. The call returns an answer at the normal price, and that charge is final: no credit follows afterward. To learn the cause of the failed token, record `usage.fallback_credit.status.reason` from the retry's response. The field is part of fallback credit, the Claude Platform beta (`fallback-credit-2026-07-01`) for retrying refused requests on another model.